# How to Set Up a Workflow for the Claude Security GitHub Action

Anthropic's Claude Security GitHub Action scans pull requests or whole repositories for vulnerabilities. Its documentation sets rules for the workflow that calls it. These steps apply several of them.

1. **Pin a full commit.** Reference a release's full commit and never a branch, because the action runs with `sudo`. The plugin's page gives the latest commit; put it after the `@` in each workflow. Nothing warns you when a newer release appears, so check the page yourself.

   ```yaml
   - id: claude-security
     uses: anthropics/claude-plugins-official/plugins/claude-security@{full-commit}
   ```

2. **Give the scan its own workflow.** Move unrelated steps and jobs to another workflow. The action changes the runner, and it trusts earlier runs of its own workflow.
3. **Configure every checkout.** Each `actions/checkout` step needs `persist-credentials: false`.
4. **Remove forbidden constructs.** Do not use `pull_request_target`, `uses: ./...` or `services:`, and start no server in the job.
5. **Review `claude_args`.** This input passes extra arguments to Claude Code. It must contain no `--settings`, and it must not allow a git command, the `Skill` tool or a GitHub MCP tool.
6. **Clear out secrets.** Leave no credential in the checkout, in `claude_args` or in `model_base_url`, the input that holds a model gateway's URL. Variables whose names begin with `CLAUDE_` or `LC_` must hold no other secret.